Reviewing a surprising score usually means asking who answered, what was said and what the output looked like. A hillclimb `state.json` (claude-api skill, schema v2) has an optional field for each question on `RepResult`, the record of one repetition. The producing model's id, read from the response, goes in `model`. The conversation, as a `Turn[]`, goes in `transcript`. A relative path to the repetition's output screenshot goes in `attachment`.

```json
{
  "scores": { "correct": 0 },
  "attachment": "shots/case_12_rep0.png",
  "transcript": [{ "role": "user", "content": "Draw a login form." }]
}
```